The billing project in the BigQuery REST API is the project named in the request URL, the `{p}` in `/projects/{p}/jobs`. It pays for the query and needs the `bigquery.jobs.create` permission. The data itself can live in a different project, which the SQL reaches through fully-qualified table names. According to the bigquery-api skill in anthropics/claude-tag-plugins, a `403 accessDenied` response often means the caller has permission on one of the two projects but not the other.